**`GetStatementResult`**

`GetStatementResult` is the Amazon Redshift Data API action that fetches a statement's rows. The request is `{"Id": "...", "NextToken": "..."}`, with `NextToken` used for paging. The response holds `ColumnMetadata`, `Records`, `TotalNumRows` and `NextToken`, and each record is an array of typed fields. The redshift-api skill in Anthropic's claude-tag-plugins repository gives this example:

```json
{
  "ColumnMetadata": [{"name": "id", "typeName": "int8", "nullable": 0, ...}],
  "Records": [
    [{"longValue": 42}, {"stringValue": "foo"}, {"isNull": true}]
  ],
  "TotalNumRows": 1234,
  "NextToken": "..."
}
```